**I assume I need a FamilySearch account or an existing tree before AncestralFire is any use. Right?**

No, neither is required. The Claude marketplace listing for AncestralFire, a genealogy and family history plugin, says you can "start free right in chat by naming 1–2 grandparents (zero external accounts needed)." Naming one or two grandparents in the conversation is enough to begin. People who already have family data have two other ways in, according to the same listing. They can bring a GEDCOM file, or they can bring a FamilySearch tree, which the listing marks as optional.